**Q: A coworker told me data-context-extractor hands you one big questionnaire to fill out up front. Is that how the interview works?**

That's mistaken on both timing and format. When creating a new skill, the data-context-extractor skill in Anthropic's Data Analyst plugin (anthropics/knowledge-work-plugins) has Claude ask its core questions after schema discovery, and the instruction is to ask them "conversationally (not all at once)". There are five topics: entity disambiguation (what words like "user" or "customer" mean at your company), primary identifiers (which IDs identify an entity), key metrics (how the most requested numbers are calculated), data hygiene (what should always be filtered out) and common gotchas (mistakes that new analysts typically make).